**Q: I'm on Amazon Bedrock in the EU and Claude Code still uses older models. I thought everyone on Bedrock moved to 5.6?**

Not every region moved. Claude Code 2.1.354 (December 21, 2026) kept Amazon Bedrock on an older Opus and Sonnet in the EU, Japan and Australia while those regions have no 5.6 profile. This environment variable moves you to global profiles, and it applies to all models:

```bash
export ANTHROPIC_BEDROCK_REGION_PREFIX=global
```

Be aware of what happens with full model IDs. An ID such as `claude-opus-5-6` can go to the `global.` profile if your region has no profile for it. To stay in your region, map that ID to a regional profile in `modelOverrides`.